**I mark a job as failed whenever `session.status_rescheduled` shows up. A teammate says that's wrong. Who's right?**

Your teammate. In Claude Managed Agents webhooks (beta), `session.status_rescheduled` means the session hit a transient error and is retrying automatically, so the job hasn't ended. The end of a session is reported by `session.status_terminated`. That event has two possible causes, an unrecoverable error or the session being archived, so it doesn't always signal a failure either; fetch the session with a `GET` call for its current state. Two more session events also report something other than an ending: `session.updated` fires when properties such as the name or configuration change, and `session.outcome_evaluation_ended` fires when outcome evaluation completes for a single iteration.